**Who can get Claude's GitHub pull request reviews**

Two conditions decide whether an organization can have Claude's agents review its GitHub pull requests and leave inline findings. The organization must be on a Team plan or an Enterprise plan, and it must not have zero data retention enabled. A Team organization without zero data retention meets both conditions and can use the feature, which is called Code Review for Claude Code.